**`ant apply` refuses to insert my tool file.** *It sits at `agents/get_ci_status.json`, right beside `agents/reviewer.md`, and is listed under `tools`.*

Location is the problem. The Claude API's `ant apply` command reads files directly in `agents/` as agents, and it won't insert a file that it would also read as an agent. Move it to a subdirectory such as `agents/tools/`.

Under `tools`, a path or glob names YAML or JSON files rather than resources. Each file's contents, either one tool or a list of tools, are inserted at that position in the list:

```yaml
tools:
  - type: agent_toolset_20260401
  - ./tools/*.json
```

`agents/tools/get_ci_status.json` holds one custom tool:

```json
{
  "type": "custom",
  "name": "get_ci_status",
  "description": "Get the CI status of a pull request",
  "input_schema": {
    "type": "object",
    "properties": {
      "pull_request": {
        "type": "integer",
        "description": "Pull request number"
      }
    },
    "required": ["pull_request"]
  }
}
```